An online furniture shop needs fresh descriptions for 40,000 catalog items. The developer's script loops through them one Claude request at a time, at full price, although nobody needs the text until next week.

Work that can wait suits the Message Batches API. It processes large batches of messages asynchronously, so the script submits the requests and collects results later instead of waiting on each reply. Batch processing costs 50 percent of the standard Claude API cost, which halves the price of the catalog job. The developer would turn each item into a message and submit them through the Message Batches API. The feature launched in beta on October 8, 2024, and since December 17, 2024 it has needed no beta header.